**Keeping other websites away from a localhost server**

Jonas runs a C# tool server on `localhost:3000` and browses the web on the same machine. He assumed that the SDK blocks pages from other sites that try to call it.

The Model Context Protocol (MCP) transport specification obliges servers to validate the `Origin` header, which names the site a browser request comes from, but the MCP C# SDK leaves this undone. ASP.NET Core middleware fills the gap and protects against DNS rebinding:

```csharp
string[] allowedOrigins = [serverOrigin];
builder.Configuration["AllowedHosts"] = "localhost;127.0.0.1;[::1]";

// after builder.Build(), before app.UseAuthentication()
app.Use(async (context, next) =>
{
    var origin = context.Request.Headers.Origin.ToString();
    if (origin.Length > 0 && context.Request.Path.StartsWithSegments(mcpPath)
        && !allowedOrigins.Contains(origin))
    {
        context.Response.StatusCode = StatusCodes.Status403Forbidden;
        return;
    }
    await next();
});
```

For Jonas, `serverOrigin` is `http://localhost:3000` and `mcpPath` is `/mcp`. A non-empty, unlisted origin on that path gets `403`, while requests without the header pass this check. `AllowedHosts` lists the host names that the server doesn't reject.